**Q: Can I time an announcement to Anthropic's approval, so our live Linked billing app's new homepage appears only then?**

Approval doesn't control visibility. A change to a live Linked billing app takes effect the moment the Claude Console saves it, so customers see the new homepage before the review ends, while the app's status reads **In review**. The same holds for the other reviewed edits: name, logo, and redirect URIs. Time the announcement to the save instead, and remember that new connections are limited to test users until Anthropic approves the change. Organizations with invoiced billing have no review for changes. Linked billing is part of Claude Platform OAuth, which is in beta.